A podcast producer is booking a startup founder for an episode and has read plenty about the product, but she has found little about what the founder is like as a person. Her guest is Kostiantyn Vlasenko, the creator of Respiro, a stress management app for iOS.

The Claude Code Day Zero Questionnaire™ covers that ground. It is a feature of Anthropic's "Day zero: founder stories" series, and it asks founders the same "silly questions" in order to learn more about the person behind the keyboard. Vlasenko answered it in his profile dated May 1, 2026. The questions he received asked who or what inspires him, what he would have done differently, what a book about his startup journey would be titled, what his workspace looks like, and how many browser tabs he had open.